**Q: I'm new to the content moderation recipe in Anthropic's claude-cookbooks repo. What does its sample marketplace policy look like, and what do the rules depend on?**

The Northwind Marketplace listing policy is plain English, written as numbered clauses under four headings: prohibited claims, off-platform activity, counterfeit risk, and regional and seller rules. Its clauses turn on listing text, price, product category, seller status and region. Clause 2.2 rejects outright any listing that asks buyers to pay outside the marketplace. Under 3.1, a listing naming a luxury brand and priced under $100 is flagged for counterfeit review, or rejected if it also asserts authenticity. Clause 4.1 bars new sellers from listing blades and tools, and refuses them from every seller in the EU marketplace. Clause 4.2 flags new sellers' electronics priced above $500 for review before publication.